**Q: Claude Code's PowerShell tool denies `rmdir` on my home directory. I put the override variable in settings.json under `env` and nothing changed. Is it broken?**

It isn't broken. The variable, `CLAUDE_CODE_DISABLE_POWERSHELL_CMD_RM_DENY`, is one that Claude Code ignores in a settings file's `env` block. Set it in your shell before you launch `claude`:

```powershell
$env:CLAUDE_CODE_DISABLE_POWERSHELL_CMD_RM_DENY = "1"
claude
```

A value of `1` turns off the PowerShell tool check that denies four `cmd` built-ins, `rd`, `rmdir`, `del` and `erase`, when they target a system path such as a drive root or your home directory. Check your version too, because the variable requires Claude Code v2.1.283 or later.